When a customer disconnects an account from a travel-booking assistant, a cleanup job should remove that one stored login. The developer granted `DeleteVault`, and the removal is still denied.

Claude Platform on AWS authorizes credential routes with the AWS IAM actions of the parent vault, the Claude Managed Agents resource that holds credentials. Removing a single credential with `DELETE /v1/vaults/{id}/credentials/{id}` needs `UpdateVault`. `DeleteVault` maps to `DELETE /v1/vaults/{id}`, the vault itself.

The credential routes split this way:

- `GetVault`: `GET /v1/vaults/{id}/credentials` and `GET /v1/vaults/{id}/credentials/{id}`
- `UpdateVault`: `POST /v1/vaults/{id}/credentials`, `POST /v1/vaults/{id}/credentials/{id}`, `POST /v1/vaults/{id}/credentials/{id}/archive`, and the `DELETE` above

Swapping the grant to `aws-external-anthropic:UpdateVault` makes the job work. It also lets the job create, update and archive credentials.